**Q: I heard that to test prompts in the Anthropic Console you now have to supply a reference answer, and that outputs get marked pass or fail. Is that accurate?**

Neither part is accurate. The Anthropic Console's prompt evaluator lets users test their prompts under various scenarios. On October 14, 2024, Anthropic announced that it had added an "ideal output" column to the Evaluations tab, and that column is optional. Its purpose is to help benchmark and improve prompt performance. Grading is on a 5-point scale, and Anthropic says that the ideal output column helps users grade model outputs on that scale effectively and consistently.